# Why a resumed request still uses the old param

When a resumed turn on an Anthropic Go SDK message thread (beta) keeps sending a value from the call that stopped, check how the override was attempted. Setting a header with `option.WithHeader` does not replace it, nor does reassigning a value that the field already held, zero value included. Handle each param on its own: hand it to the resuming call, or change it to a different value in `thread.Params` or in the runner's `Params`.